**One of our healthcare customers isn't ZDR-eligible, so their requests move to the 30-day workspace. Anything to watch for?**

Read your Business Associate Agreement (BAA) before moving them. If it covers protected health information (PHI) only when you use zero data retention (ZDR), PHI must not go through any Claude workspace with 30-day retention. That includes the workspace you set up for end customers who aren't eligible.

There is a separate route when you need PHI on a model that requires 30-day retention: ask your Anthropic account team about a separate HIPAA-ready organization. Hold back all PHI until the account team confirms that the organization is ready.